**What exactly is "extended thinking," and who is it for?**

*I inherited a Claude API service with `budget_tokens` all over it. Before I touch anything: what's the status of this feature, and what does it run on?*

Extended thinking gives Claude a fixed thinking budget, set with `budget_tokens`. It's a deprecated setting for earlier models, intended for cases where adaptive thinking isn't available. These models support it:

- `claude-haiku-4-5-20251001`
- `claude-opus-4-5-20251101`
- `claude-sonnet-4-6`
- `claude-opus-4-6`
- `claude-mythos-preview`

A model that lacks extended thinking rejects `thinking.type` `enabled` with a 400 `invalid_request_error`. The migration path for your inherited requests is to move from `budget_tokens` to adaptive thinking and effort.